Archiving and expiry differ from disabling for a Claude API key. Once a key is archived or expired, it can't be turned back on, whereas a disabled key can be. Someone holding an archived or expired key therefore can't reactivate it with a POST to `/v1/organizations/api_keys/{api_key_id}/enable`. That request, named Enable API Key, exists to reactivate disabled keys, apart from disabled Admin API keys, which require the Console.